A literature-review agent for graduate students, built on the Claude API, keeps returning thin reports in testing. The developer concludes that the model can't handle deep research, although her agent loop ends every task after five steps.

The scaffold is the code and configuration wrapped around the model, and from outside its limits look like gaps in model capability. A missing tool, a tight step budget, a retry policy that gives up early, or a template that drops context can each produce that impression in an eval.

Where practical, she should vary one layer while holding the other fixed. She can keep the same model and raise the step budget, or keep the scaffold and swap the model. Comparing those runs attributes the thin reports to the right layer before she decides what to change.